Duplicate rows can appear in an archive after an ingestion job crashes midway through reading `GET /v1/compliance/activities` and then repeats its requests. Checking each incoming record's `id` against those already stored removes the repeats. This is expected from the Compliance API Activity Feed, whose delivery model is called at-least-once: correct pagination yields the full set of activities, and retries following a partial failure may send some of them a second time.